Someone on a team building a Claude-powered spreadsheet-formula helper disabled a flaky tool on Tuesday and told no one. Wednesday's eval run shows a different score, and the developer credits their prompt edit.

Eval hill-climbing (`/claude-api hillclimb`) guards against this with an environment fingerprint, a record of the conditions under which a score was measured. It has five parts: the repo commit, the lockfile hash, any local patches or stubs, the disabled tools and the model id. The fingerprint is recorded together with the baseline, which is the unmodified app's run across the full eval set. It is then re-verified before each round's run. On Wednesday the check would have shown a new entry under disabled tools. A changed fingerprint means taking a new baseline, because the comparison with the old one is broken whichever way the score moved.